**Q: We automate everything, and our services are a mix of Go and Java. Which endpoint registers a customer's bucket for Enterprise Frontier Safeguards, and how do I tie it to that customer? Some of them are on Google Cloud.**

Use the Admin API's `POST /v1/organizations/external_storage` and set `user_profile_id` to the customer's user profile ID. The SDKs spell the field differently:

- Java: `userProfileId`
- PHP: `userProfileID`
- C# and Go: `UserProfileID`

For Google Cloud Storage, send the same request as for Amazon S3, but swap the `aws` `provider_config` for the `gcp` one used to register a Cloud Storage bucket. That field is `providerConfig` in Java and PHP, and `ProviderConfig` in C# and Go. Enterprise Frontier Safeguards (EFS) is in beta on Claude Platform, so talk to your Anthropic account team before attaching the bucket.